Two lines, not one, come out of the `ant` CLI when you trim a Claude API error down to its message:

```text
GET "https://api.anthropic.com/v1/agents/agent_011CZZVDfwpymJkThABEftc3": 404 Not Found
Agent not found.
```

The upper line reports the method, URL and response status, and it stays even when the body is cut down. A script parsing stderr should expect it before the message. This output comes from looking up an ID that belongs to no agent with `--transform-error error.message --raw-output`:

```bash
ant beta:agents retrieve --agent-id agent_011CZZVDfwpymJkThABEftc3 \
  --transform-error error.message --raw-output
```